**Q: Do I need special syntax to manage feature flags with the Confidence plugin, or can I just tell Claude what I want?**

You can ask in ordinary language. With the Confidence plugin in Claude Code, you describe what you want done with your Spotify Confidence feature flags and ask Claude to do it. The plugin's marketplace listing offers three example requests: "create a feature flag for the new checkout flow", "list all active flags" and "resolve flag values for user segment X". Slash commands are what the listing points to for other jobs, such as `/confidence:migrate-posthog` for a migration from PostHog or `/confidence:onboard-confidence` for setting up a new Confidence account.